A consultant is building several automated assistants for a client and has limited hours. Each assistant needs its own job instructions, and something must also watch people's reactions and revise those instructions. He asks where careful writing pays back most.

Warp's team recommends putting extra effort into the improver skill. In Warp's design, described on claude.com on August 26, 2026, a base skill holds an agent's domain instructions, and the improver skill is the observer agent that proposes edits to it from human feedback. Effort on the improver pays off beyond the immediate agent loop because improver skills are very reusable across different use cases. Founder Zach Lloyd explains: "Outside of the domain specific knowledge component, this is a fairly reusable mechanism—the improver skill for a code review agent is not that different from the improver skill for any other agent."